The technical-specifications worker was the first of three worker LLMs in the sample run of the Claude Cookbook orchestrator-workers tutorial (Python, December 19, 2024), where an orchestrator LLM assigns subtasks to workers. Asked for a detailed, feature-focused description of an eco-friendly water bottle, it produced a spec sheet in Markdown, organized with headings and bullet lists. Its sections dealt with materials and construction, environmental certifications, sustainability metrics, durability, physical dimensions, compliance testing and the supply chain.